An agent loop that answers only its own custom tools can overlook a call to the wait tool in Claude's last response. That omission invalidates the next Claude Messages API request, as does placing text in front of a result. All calls of a response, the wait call included, are answered at the start of the following message. Either mistake is reported as a 400 error: `` `tool_use` ids were found without `tool_result` blocks immediately after ``.